To learn whether Anthropic served a given session's git on a runner started with `--use-anthropic-git-proxy`, check the runner's log, which records the decision per session from Claude Code v2.1.267 onward. A refusal to serve appears as one `[runner:warn]` line with `the server withheld Anthropic-managed git for this session`. A served session appears as a `[runner:session]` line with `governed git ACTIVE`. When both are missing and the runner predates v2.1.267, update it. This applies to Claude Code self-hosted environments, a public beta for Team and Enterprise plans.